**The plugin object says the scan passed. Does that cover the newest build, the one we haven't promoted yet?**

It does not. A plugin in the Claude Enterprise Plugins API has two version IDs, both prefixed `pluginver_`: `served_version_id`, the version members get, and `latest_version_id`, the newest version. The fields `content_scan`, `reach`, `components`, `display_name`, `description`, and `manifest_version` all describe the served one. That is why a single call to `GET /v1/organizations/plugins` shows what members are being served.

When the two IDs differ, the `pass` you see belongs to the served version only. To check the newer, unserved build, list the plugin's versions with `GET /v1/organizations/plugins/{plugin_id}/versions`.